**I said yes once to Claude learning my email style. Is it now scanning my Sent folder in the background?**

No. Claude for Outlook reads sent mail to build your writing style guide only when you have just agreed, and one agreement covers one read. The add-in stores no standing agreement. Loading the add-in, starting a new chat, a change of user, a timer, or an earlier attempt that failed will never start the read. When you do agree, the add-in sends recent sent mail to the model endpoint, the service that runs Claude for your deployment, and it includes the first recipient's address of each message.